A month into her department's AI trial, a finance director must tell the business whether it is on course. Early enthusiasm was high, but she wonders what signs of trouble she should be watching for.

Anthropic's Enterprise AI Transformation Guide assigns this question to the monthly business review. That review should present trend analysis showing whether pilot trajectories will meet success thresholds. It should also carry early warning indicators, and the guide names two examples: declining user engagement after the initial month, and plateauing efficiency gains. Monthly review is the guide's interval for identifying trends, while weekly tracking catches issues early. The director's presentation would show where the numbers are heading against the thresholds, and note whether engagement has dropped or efficiency gains have flattened.